**One struct as both handler input and schema in Go**

A single struct can serve as the typed argument of a tool handler and as the origin of the tool's JSON input schema. That is how the Claude Go SDK's beta tool runner, its automatic tool loop, works: the struct's fields carry `jsonschema:` tags, and the SDK inspects the type by reflection to produce the schema. The struct is picked up from the handler passed to `toolrunner.NewBetaToolFromJSONSchema`.

```go
type CalculateSumInput struct {
	A int `json:"a" jsonschema:"required,description=First number"`
	B int `json:"b" jsonschema:"required,description=Second number"`
}

calculateSum, err := toolrunner.NewBetaToolFromJSONSchema(
	"calculate_sum",
	"Add two numbers together.",
	func(ctx context.Context, input CalculateSumInput) (anthropic.BetaToolResultBlockParamContentUnion, error) {
		return anthropic.BetaToolResultBlockParamContentUnion{
			OfText: &anthropic.BetaTextBlockParam{Text: fmt.Sprintf("%d", input.A+input.B)},
		}, nil
	},
)
if err != nil {
	log.Fatal(err)
}
```